A support engineer investigating a customer complaint has the identifier of one specific piece of a phone call and wants its details, not a whole list of calls. In the Zoom plugin from Anthropic's knowledge-work-plugins repository, the Phone API Service Pattern example provides `getCallElement(accessToken, callElementId)` for that lookup. The function places the identifier in the URL path of the Zoom Phone call element endpoint and returns the parsed JSON response without reshaping it:

```javascript
export async function getCallElement(accessToken, callElementId) {
  const res = await fetch(`https://api.zoom.us/v2/phone/call_element/${callElementId}`, {
    headers: { Authorization: `Bearer ${accessToken}` },
  });
  if (!res.ok) throw new Error(`call_element failed: ${res.status}`);
  return res.json();
}
```

Unlike the example's other function, `getCallHistory`, which maps rows into a normalized shape, this one hands back whatever the endpoint sent. It serves the example's goal of supporting the current call history/call element model.